**Readable copies cover more than flagged requests**

An engineer behind a real-estate listing writer gives her whole product group read access to the company bucket where Anthropic delivers data. She assumes that the only readable conversations in there will be the ones that raised a safety concern.

In Enterprise Frontier Safeguards (EFS, in beta), the readable copies are called Transcripts. A Transcript reproduces a prompt and its response, and Anthropic writes it in a form the customer's team can read. Transcripts aren't limited to requests tied to a Safety Case, the record that carries details such as status, policy categories and any enforcement action. They might also include requests that never lead to one.

An ordinary request for a listing description could appear there in readable form. Before she selects a bucket under **Safety Case and Transcript storage**, she should plan who can read that bucket.